**Q: Does a server have to be in my Inspector catalog before `mcpdo` can connect? I just want to poke at a local build and a remote URL.**

It doesn't. `connect` in `mcpdo`, the experimental MCP Inspector client, accepts either a catalog entry name or an ad-hoc target. An ad-hoc target can be an HTTP/SSE URL or a command that launches a stdio server:

```bash
mcpdo connect my-server                        # from the default catalog
mcpdo connect my-server --config ./mcp.json    # from a read-only config file
mcpdo connect https://example.com/mcp          # ad-hoc HTTP/SSE server
mcpdo connect node build/index.js              # ad-hoc stdio server
```

The last two lines cover your remote URL and your local build. The `--config` form takes the named entry from a read-only config file.